**Troubleshooting: a Console Admin API key cannot read Claude activity records**

*Situation.* A script for a Claude Console organization (the kind used to build with the Claude API) is supposed to read activity records, known as the Activity Feed, through the Compliance API. The Compliance API is the interface that reads records for audits. The script's key does not give it access.

*Check whether the feature is on, and at which level.* Companies with Claude Enterprise normally have a parent organization holding linked organizations, which can be Console or Enterprise ones. The Compliance API is among the features switched on once for that parent, after which it covers every linked organization. If your Console organization is linked to a parent, look there. Single sign-on is also configured on the parent. A standalone Console organization has no parent layer to inspect.

*Check when the key was made.* The key that can read activity records is a Console Admin API key created after the Compliance API was turned on. If the script holds an older key, have an admin issue a new one and swap it in.

*Check which family the key belongs to.* Enterprise Admin API keys are a separate credential. Such a key manages a Claude Enterprise organization, the kind for using apps such as claude.ai, and it works through whichever APIs its scopes include. For the Console organization's Activity Feed, confirm that the script uses a Console Admin API key.